`COMPACT_AT_TOKENS` is the application-defined threshold in Anthropic's Python loop for on-demand compaction (Claude API beta, header `compact-2026-09-04`). The loop compares it with the last response's input plus output tokens; output counts because the next request resends the reply. Compaction runs only if another turn remains. The value 2,000 is low on purpose so that a short conversation compacts, and a real limit belongs near the application's input budget.

```python
COMPACT_AT_TOKENS = 2000
conversation_tokens = response.usage.input_tokens + response.usage.output_tokens
if conversation_tokens > COMPACT_AT_TOKENS and turn < len(QUESTIONS):
    ...  # send the compaction request
```